**Worked example: one CI run against a fresh Claude Code test environment**

A team rebuilds its runner image and wants proof that it works before promotion. It uses Claude Code self-hosted environments (public beta, Team and Enterprise plans) and a long-lived Linux CI host that runs both the runner and the test script.

Beforehand, an engineer ran `claude auth login` once, interactively, on that host, with a dedicated automation account, `ci-bot@example.com`. The job has just created an environment through the API and holds its ID in `$ENVIRONMENT_ID` and its secret in `$ENVIRONMENT_SECRET`.

1. The job exports `E2E_REPLY_DIR` and installs the capture hook, a Stop hook that appends each turn's final reply to `$E2E_REPLY_DIR/<session_id>.txt` for the script to read.
2. It starts a runner with `SELF_HOSTED_RUNNER_ENVIRONMENT_SECRET=$ENVIRONMENT_SECRET` and `--lock-to-account ci-bot@example.com`. The address is the one `claude -p` is signed in with, and the lock keeps other people's sessions away from this host's Claude sign-ins.
3. It exports `CLAUDE_TEST_ENVIRONMENT_ID` with the value of `$ENVIRONMENT_ID`.
4. From a git checkout, it runs the test script, which creates a session, waits for the reply, sends a follow-up and checks that reply too. The first dispatch, with the prompt in `$TURN1` and the git ref in `$TEST_REPO_REF`, is:

```bash
create_json=$(claude -p "$TURN1" --environment "$CLAUDE_TEST_ENVIRONMENT_ID" \
  --ref "$TEST_REPO_REF" --output-format json < /dev/null)
```

When the run finishes, the job removes the environment so the next run starts clean. `$ADMIN_TOKEN` is an Owner's claude.ai OAuth access token, read fresh for this run and passed on stdin, which needs curl 7.55 or later:

```bash
curl -fsS -X DELETE -H @- \
  -H "anthropic-beta: ccr-byoc-2025-07-29" -H "anthropic-version: 2023-06-01" \
  "https://api.anthropic.com/v1/code/runners/self-hosted/pools/$ENVIRONMENT_ID" \
  <<<"Authorization: Bearer $ADMIN_TOKEN"
```